No affiliation with Bluesky, no sponsorship from Bluesky and no endorsement by Bluesky: those are the three disclaimers attached to one Claude marketplace plugin built for writing on that platform. The skills inside it are described as independent, and they were developed by Automations.app rather than by Bluesky. The plugin carrying these disclaimers is named Bluesky Posts Skills by Automations.app.